Clearing out old records in Dataverse can be requested with a single sentence, such as "Bulk delete activities older than 2024". Loading a file works the same way, with "Import this CSV into the contacts table", and so does looking up records, with "Show me my open deals over $100K closing this quarter". All three are example use cases given for the Microsoft Dataverse plugin, which connects AI coding agents to Dataverse.